**Effort, fast mode and geography share one home**

Three separate wishes lead to the same field in Claude Managed Agents: picking an effort level, enabling fast mode, and fixing the geography where the agent's model requests are served. Each becomes a key beside `id` once the agent's `model` is written as an object, namely `effort`, `speed` and `inference_geo`. Fast mode is available only on models that have it, and the geography key works only on models with geographic inference pinning.

```json
{"id": "claude-opus-5-6", "effort": "high"}
{"id": "claude-opus-5-5", "speed": "fast"}
{"id": "claude-opus-5-6", "inference_geo": "us"}
```